**Redacting and stripping in the self-hosted Agent Proxy**

Redacting and stripping are the two ways an administrator of Claude Code's self-hosted Agent Proxy keeps a header value out of the request checks the proxy sends to Anthropic. Redacting, set with `SELF_HOSTED_AGENT_PROXY_REDACT_HEADERS`, replaces the value in the check with `redacted-by-agent-proxy`. Stripping, set with `SELF_HOSTED_AGENT_PROXY_STRIP_HEADERS`, removes the session's header from requests the proxy decrypts and leaves the check with only the name. Query values can be redacted as well, through `SELF_HOSTED_AGENT_PROXY_REDACT_QUERY_KEYS`, but that redaction is best effort only.